**Since our org has zero data retention, I figured my chats in the Claude desktop app aren't stored either. Same for Cowork?**

Neither is covered. Zero Data Retention (ZDR) for Claude Code on Claude for Enterprise covers Claude Code inference, and it doesn't stretch to chat even when your organization has it enabled. Chat conversations follow standard data retention policies wherever you have them: on claude.ai, in Claude Desktop, or in the Claude mobile apps. Cowork sessions are outside ZDR as well and follow the same standard policies. So a question typed into Claude Code in your terminal and the same question typed into a chat in Claude Desktop are treated differently, even under one ZDR organization.